**Types of the citation fields `source` and `title`**

`source` is a string and `title` is a string or null in a `search_result_location` citation, the object that the Claude Messages API returns when an answer cites one of your `search_result` blocks. Both values come from the original search result. If you sent `"source": "https://docs.company.com/quickstart"` and `"title": "Getting Started Guide"`, a citation of that result carries those same two values. On the request side both fields are required strings, but code that parses the response should still allow for a null `title`.